**Session tokens under WAG: reuse window**

WAG, workload authorization grants (beta), is how self-hosted Claude Managed Agents servers obtain an OAuth access token for an agent from the authorization server that protects an MCP server. Once a session has a token, the servers go on using it until it nears expiry, with a ceiling of one hour. Changes made at the authorization server in that period may not reach the session. Revocation doesn't guarantee an immediate stop either, because an issued token can keep working up to its expiry.